**How Claude identifies itself to an OAuth MCP server**

When a remote Model Context Protocol (MCP) server uses OAuth sign-in, the person adding it to Claude as a custom connector has to pick how Claude presents itself to that server. This applies to Pro and Max users and to owners setting up Team or Enterprise connectors. If the server's documentation demands a client you register yourself, the right choice is "Your own OAuth client." That option is meant for this case only; the other two choices are "Claude's OAuth client (CIMD)" and "Automatic registration (DCR)."